Chidi teaches a weekend coding course and shares a Claude Code plugin from GitHub. Several students run a Claude Code version that his newest release doesn't support, so they rely on an earlier tagged release. Most of them have never set up an SSH key with GitHub.

Claude Code v2.1.323 or later finds an earlier compatible release by looking up git tags. When the plugin's source is written as `owner/repo`, or is a relative path in a marketplace that was added as `owner/repo`, users with no GitHub SSH key should set this variable:

```bash
CLAUDE_CODE_PLUGIN_PREFER_HTTPS=1
```

With it set, the tag lookup uses HTTPS. Because the setting is on the user's side, Chidi adds it to the install instructions that he hands out.